A recruiting firm has one internal MCP (Model Context Protocol) server for candidates and another for job openings. Both offer a tool called `search`, and the developer wants a single Claude agent to query each.

On Claude Managed Agents (beta), a self-hosted sandbox worker can act as the MCP client and serve the tools as custom tools, which are tools run by the developer's code. Tool names must be unique within the agent, though, and the SDK's MCP helpers keep whatever name the server uses. Converting both would yield two tools named `search`.

The fix is to define the wrapper by hand under a prefixed name, such as `jobs_search`, and have its implementation call the jobs server's original `search` tool. The name declared on the agent must match the one the worker registers. The prefix cannot be `mcp__` or `ant__`, since both are reserved.